**How to trace a Claude Code transcript message back to its API request and response**

These steps need Claude Code v2.1.274 or later, because the index file and the linking attributes arrived in that version.

1. Start Claude Code with OpenTelemetry enabled and raw bodies written to a directory:

```bash
export CLAUDE_CODE_ENABLE_TELEMETRY=1
export OTEL_LOGS_EXPORTER=console
export OTEL_LOG_RAW_API_BODIES=file:/tmp/claude-bodies
claude
```

2. Read the index, to which Claude Code appends a JSON line per logged response:

```bash
cat /tmp/claude-bodies/index.jsonl
```

Each line has nine fields: `timestamp`, `session_id`, `query_source`, `model`, `request_id`, `message_id`, `message_uuid`, `request_file` and `response_file`.

3. Find the line for your message and open the files that it names. A response is saved untruncated as `<dir>/<request_id>.response.json`. The `claude_code.api_response_body` event points to that file through `body_ref`, an absolute path that takes the place of an inline `body` in file mode.

4. To make the link in your telemetry backend instead, use the event's attributes. `message.uuid` is the UUID of the response's final transcript entry. `request_body_id` equals the value on the `api_request_body` event that the response answers. The pair connects a transcript message to both bodies. A third attribute, `message.id`, is the `id` that the API assigned to the response.

5. If the message led to a tool call, extend the trace to the permission decision. From v2.1.310, the `claude_code.tool_decision` event has a `request_id` naming the API response that contained the call, or contained the Code Mode code that made it. Match it against `request_id` on the response event. The attribute is missing when that response had no request ID, or when no API response contained the call or its code.